**Q: Got a request ID starting with `slir_`. Python for yes, Python for no? (Claude Enterprise spend limits.)**

That ID identifies a spend limit increase request. Saying yes requires a number from you: the request has no requested amount, so you supply the new cap as `amount`, a string in minor units such as cents. Saying no takes the same ID sent to the deny endpoint. Run one of these two Python SDK calls:

```python
import anthropic

client = anthropic.Anthropic()

# Approve
client.beta.organization.spend_limits.increase_requests.approve(
    "slir_01AbCdEfGhIjKlMnOpQrSt", amount="75000", suppress_notification=True
)

# Or deny
client.beta.organization.spend_limits.increase_requests.deny(
    "slir_01AbCdEfGhIjKlMnOpQrSt", suppress_notification=True
)
```

Both need an Enterprise Admin API key with `write:spend_limits`. `suppress_notification=True` is for setups where your own system notifies the requester.